After upgrading the Zoom Meeting SDK in an Android app, a developer should re-test three areas: the breakout, raw data and advanced feature modules. Rebuilding against a pinned SDK version and going back over renamed interfaces in the API reference map complete the set of recommended steps. The partner-built Zoom plugin for Claude gives this guidance in its meeting-sdk skill, on the Android Common Issues page, in the entry named "Version drift breakage."